A score of 0.7-1.0 counts as achieved, 0.4-0.6 counts as progress, and 0.0-0.3 counts as missed when OKRs (Objectives and Key Results) are graded at the close of a period, and the grading is meant to be honest. Teams are not supposed to wait until then to look, however. A review halfway through the period lets them shift effort when certain Key Results have clearly gone off track. The scale and the mid-period review are both recommended by the metrics-review skill in Anthropic's product-management plugin.